**Q: Our wrapper fills in every sampling option with its default, so `temperature` and `top_p` always go out together. Surely defaults are harmless? Claude Haiku 4.5 returns a 400.**

They aren't harmless here, because the presence of both fields triggers the error. A Claude API request that has both `temperature` and `top_p` returns a 400 error even at the default values. This holds on Claude Opus 4.5, Haiku 4.5, Opus 4.6, Sonnet 4.6, Claude 4.7 and later models, and Claude Mythos Preview. Have the wrapper send at most one.

`top_k` can be combined with either one where it's accepted: API version `2023-06-01`, on Claude Opus 4.6, Sonnet 4.6, Opus 4.5 or Haiku 4.5, without thinking. API version `2026-10-21` accepts none of the three fields.